During an on-call shift at a media company, Adaeze finds that trace export to the team's collector has been turned off. Before she messages her colleagues, she wants to know whether someone switched it off on purpose or whether it happened automatically.

The Anthropic Terraform provider records this on the `anthropic_telemetry_destination` resource, which manages an OTLP/HTTP endpoint that receives a workspace's spans. Under the `disabled` branch of `state` sits `state.disabled.reason`. This attribute says whether a caller or the API disabled the destination, and when the API was responsible, it also says why.

Adaeze reads the value rather than setting it, since `state.disabled.reason` is read-only. If it shows that the API disabled the destination, she turns it back on in the Console or through the API, because Terraform does not change `state`. The provider is in public beta, and breaking changes are possible.